**Does Anthropic's internal-comms skill have anything for a company message that isn't a newsletter or an FAQ?**

Yes. The internal-comms skill in Anthropic's GitHub repository anthropics/skills includes a file for that case, `skills/internal-comms/examples/general-comms.md`. A skill, in this repository, is a folder of instructions, scripts and resources that Claude loads dynamically to improve performance on specialized tasks. The general-comms.md file gives Claude instructions for writing internal company communication that doesn't fit the standard formats, which it names as 3P updates, newsletters and FAQs. Its opening instruction to Claude reads: "You are being asked to write internal company communication that doesn't fit into the standard formats (3P updates, newsletters, or FAQs)."